**Claude 3.5 Sonnet as judge: grading on substance**

Claude 3.5 Sonnet, the judge in the recorded end-to-end evaluation of the Claude Cookbook guide on Retrieval Augmented Generation (July 2, 2024), graded answers by substance. It marked a generated answer correct when the wording differed from the reference, when the format differed, or when extra detail was added. Two conditions applied: the answer kept the critical information, and it did not contradict the reference, which the evaluation called the Correct Answer.